A backend developer maintains several services that call Claude, and her company uses more than one workspace. One request behaved unexpectedly, and she cannot tell which workspace it ended up in.

The reply to the request holds the answer. Claude API responses carry a header called `anthropic-workspace-id`, which names the workspace that the request resolved to. Anthropic noted this in its changelog entry of August 11, 2026, as an item separate from that entry's main news, the Compliance API beta for transcripts of Cowork and Claude Code sessions on users' machines.

The developer reads the headers of the Claude API response and looks for this name:

```
anthropic-workspace-id
```

She compares its value with the workspace she expected. Logging the header in each service would give her the same record for later requests.